# Timeline: From policy-starter Draft to Adopted AI Policy

The `policy-starter` skill in Anthropic's ai-governance-legal plugin produces a draft AI usage policy, then closes with the decision tree from the practice profile, the file that records the team's context. Its common next steps and its adoption checklist can be grouped by when they apply.

**Once the draft exists**
- *Tune the draft.* The user walks through the `[review]` flags, which mark choices left open, and resolves them with the attorney. The skill then re-runs with those decisions built in.
- *Stakeholder summary.* A one-page version tells the board or executive committee what the policy does and doesn't do.

**Before adoption**
- `/ai-governance-legal:reg-gap-analysis` can test the draft against a specific regulation or guidance document.
- The adoption checklist at the end of the draft is worked through. Claude is told to draw it from the practice profile's governance team and escalation section, never to invent it. Typical items are:
  - review by the GC or managing partner
  - review by IT/security
  - review by HR, for the enforcement and training sections
  - board or executive committee approval, if required
  - training materials drafted
  - announcement drafted
  - effective date set
  - review cadence calendared, with annual being typical

**Once the policy is adopted**
- The policy is added to the practice profile's `## AI policy commitments` section, which is the checklist's last typical item.
- `/ai-governance-legal:aia-generation` can be used to produce training notes for each use case.
- `/ai-governance-legal:vendor-ai-review` should be run against the vendors the policy references, to check their conformance.